**What does a protocol from Anthropic's clinical-trial-protocol skill say can happen to leftover blood and tissue? Can a company end up with it, and do participants hear about findings?**

The skill's Section 10.4 guidance has the protocol state that biospecimens, meaning blood, tissue and other samples, may be stored for future research in coded or deidentified form. That research is unspecified at the time and may include genetic or genomic research, biomarker discovery or other exploratory work. Specimens may be shared with other researchers, academic or commercial. Commercial use is possible, and the participant receives no financial benefit from it. Results of future research are not returned to participants unless they are clinically actionable and the institutional review board (IRB) has approved their return.